**Moving a toolset agent off the Claude API without losing model choice**

A browsing agent prototyped on the Claude API with Claude Mythos 5.2 needs a cloud that lists that model for the browser and computer use SDK toolsets (Python and TypeScript). Three offerings keep the whole set of 14, in beta via the Messages API: Claude Opus 4.8, 5, 5.5 and 5.6, Claude Sonnet 5, 5.5 and 5.6, Claude Haiku 5.5, and versions 5, 5.1 and 5.2 of both Claude Fable and Claude Mythos. They are Microsoft Foundry (hosted on Anthropic) and the Anthropic managed and Google managed forms of Claude Models on Google Cloud.